**I've been in management long enough that I barely recognize our repos anymore. Someone told me the CTO of Thomson Reuters uses Claude Code to catch up on code himself. Is that true, and did he say how much time it saves?**

Yes, Joel Hron, CTO of Thomson Reuters, described that use in an Anthropic article dated July 8, 2026. He said Claude Code had let him "be far more technical again." His example was coming up to speed on a codebase that he hadn't touched in months, which took him minutes rather than a day. The comparison is Hron's account of his own work. The same article said that Thomson Reuters employees use Claude Code to get up to speed on code bases and to build long-running agents.